The reviewer-facing closing note of `/ip-legal:takedown --send`, part of the takedown skill in Anthropic's claude-for-legal ip-legal plugin, appears at the end of the in-chat preview of a DMCA notice and nowhere else. It reads:

> This is a draft DMCA notice for attorney review, not a notice ready to send. Sending it is a sworn statement with §512(f) exposure. A licensed attorney reviews, edits, and takes professional responsibility before submission. Do not send this unreviewed.

Section 512(f) is the provision of 17 U.S.C. that creates liability for knowing material misrepresentations in a takedown.